**Getting your own format and knowing what to check**

If a Claude Cowork draft should follow your structure and voice, place a sample you like in the folder Cowork works from, and it will match that sample. If you want to know which parts of the draft deserve attention first when reviewing, have Cowork mark its uncertain points by including the words "flag anything you're not confident about" in your request.